**Can I restart a Claude Code self-hosted runner on the same Linux VM after it exits?**

No. With the self-hosted Agent Proxy (public beta), start each runner once, on a fresh VM, and replace that VM when the runner exits.

If your fleet triggers the replacement from a `/healthz` check, two adjustments are needed. First, add the source of the check to `<monitoring-range>` in the runner egress rule, the network rule that limits what a runner can reach. Second, delay the first check until the runner has been able to register.